A parking-garage pricing tool passes its tests on the Claude API, where this Python call gives Claude Opus 4.5 a reasoning allowance:

```python
response = client.messages.create(
    model="claude-opus-4-5-20251101",
    max_tokens=16000,
    thinking={"type": "enabled", "budget_tokens": 10000},
    messages=[{"role": "user", "content": prompt}],
)
```

The release checklist assumes that the same model and setting carry over to any cloud. That assumption is unsafe. This setting is extended thinking, a deprecated Messages API feature, and support for it depends on the model and the platform together.

Claude Opus 4.5 is available for it on the Claude API, yet Microsoft Foundry hosted on Azure and Amazon Bedrock (as opposed to Amazon Bedrock (bedrock-runtime)) list only Claude Haiku 4.5. Claude Mythos Preview is listed on the Claude API and nowhere else. The checklist should verify each model and platform pair before deployment. Claude 4.7 and later models reject `budget_tokens` with a 400 error.